Users of the Apollo plugin for Claude Code and Cowork see a preview of candidate leads before any are added to an Apollo.io outreach sequence. The `sequence-load` skill shows each candidate's name, title, company and location in a table. How many it requests is controlled by `per_page`, which carries the volume the user asked for and falls back to 10. The search itself runs through `mcp__claude_ai_Apollo_MCP__apollo_mixed_people_api_search` with the targeting criteria.